Ten is the spacing, in turns, between reminders that default fan-out to parallel subagents is still active in Anthropic's Python orchestration mode example for the Claude API. The complete instructions (`MODE_ENTER`) are delivered a single time at activation and are not resent each turn. A one-line `MODE_REFRESH` follows only after several user turns have passed. These reminders are mid-conversation system messages, usable where the model and platform support them. The constant that sets the spacing is `TURNS_BETWEEN_REFRESHERS`:

```python
TURNS_BETWEEN_REFRESHERS = 10
```